`content` takes either a plain string or an array of blocks in a Claude Messages API request message. In the response it is an array of blocks, surrounded by `id`, `type`, `role`, `model`, `stop_reason`, `stop_sequence` and `usage`, as in this Claude Opus 5.6 reply:

```json
{
  "id": "msg_01XFDUDYJgAACzvnptvVoYEL",
  "type": "message",
  "role": "assistant",
  "content": [{"type": "text", "text": "Hello!"}],
  "model": "claude-opus-5-6",
  "stop_reason": "end_turn",
  "stop_sequence": null,
  "usage": {"input_tokens": 12, "output_tokens": 6}
}
```